**I'm seeing `sdk_host.screen_read` set to "spinner". I take it Claude couldn't read the simulator screen that time?**

It could. On Claude Code's `claude_code.host.mobile_simulator.action` OpenTelemetry event (v2.1.213 or later), which records actions handled by Claude Desktop's built-in iOS Simulator tools, `sdk_host.screen_read` appears on some calls that ask to read the screen after the action. It tells you whether Claude received the accessibility tree, the listing of the elements and text on the screen.

* Claude got the tree with `"agreed"`, `"changing"`, `"spinner"` or `"unchanged"`.
* Claude didn't get the tree with `"failed"`, `"stopped"` or `"two_screens"`.

The event reports only this outcome. The contents of the accessibility tree are not included in it.